**Users occasionally see a blank reply since we moved to Claude Fable 5.2. No errors in the logs. Where do I look?**

Check `stop_reason` and the content blocks. If the response ends with `stop_reason: "max_tokens"` after a `thinking` block and has no text, the model spent your whole limit on thinking. Thinking tokens count toward `max_tokens`, so a small value can run out before the answer begins.

A likely trigger is a prompt line that discourages thinking. Such a line usually keeps Claude Fable 5.1 from thinking, which let a tight limit work, but it doesn't keep Claude Fable 5.2 from thinking at `medium` effort and above.

There are two fixes: raise `max_tokens` to leave room for thinking, or pick a lower effort level.